# Design note: how organization controls appear to Claude Code users

Teams that roll out Claude Code under an organization policy or managed settings can expect a few messages to reach their help desk. This note lists them with the cause or remedy for each.

**Disabled commands.** A policy can switch off `/feedback`, `/bug` and `/share`. A user who runs one sees `/feedback is disabled by your organization's policy`, or the equivalent text naming `/bug` or `/share`.

**History tied to a sign-in.** The message `this computer's history stays with an organization's sign-in` also originates in a policy. The remedy has two parts, in order. The user first unsets any other credential or cloud provider setting, along with any gateway setting. The user then signs in to the Claude Enterprise organization whose policy caused the message.

**Marketplaces declared in managed settings.** A plugin marketplace, which Claude Code installs plugins from, can be declared by managed settings and yet stand from a different source. Two conditions stop it from being taken back. The first is an unreachable declared source:

```
Marketplace "<name>", which managed settings declare, stands from another source and cannot be taken back while its declared source is unreachable
```

The second is an unreadable `installed_plugins.json`, the list of installed plugins.

**Naming an internal marketplace.** Certain names are reserved, and Claude Code rejects them with `Cannot add marketplace "<name>": Claude Code reserves this name and cannot register a marketplace under it`. Respelling a reserved name doesn't get around the rule, because alternate spellings are rejected too. Names that impersonate an official Anthropic or Claude marketplace are refused as well.